Lena does generative art and built an elaborate per-pixel effect as the backdrop of her Claude Code mod. The Desktop app's Code tab shows only the still `Svg` underneath it. The effect is a shader, code that computes each pixel's color on the GPU, and `Shader` requires Claude Code v2.1.326 or later in the Code tab.

A shader can follow every rule and still be too heavy for the GPU. To find out, Lena runs `claude plugin validate` on the mod's directory in her shell. If it prints `needs a fast GPU`, weight is the problem. The output ranks the lines that cost the most, so she simplifies those first and runs the command again. She keeps going until the output says `runs on any GPU`.